A market analyst wants a spreadsheet of every trucking company in the United States so he can sort and filter it for a report. He has heard that a Claude plugin from FlitIQ reaches FMCSA carrier data, and he plans to ask Claude to pull the whole list in one request.

That plan does not fit the plugin. The marketplace listing for FlitIQ — FMCSA Carrier Intelligence states the limit in these words: "Per-carrier lookups only — no bulk export or list-all-carriers operation." The analyst cannot download the data set through it, and he cannot ask it to enumerate all carriers.

What the plugin supports is working carrier by carrier. For a specific company, a FlitIQ Pro or Team subscriber can look up details such as CSA BASIC scores, insurance, recent inspections, recent crashes, and per-docket operating authority.